**Changing the content of an existing message in C# after the v13 upgrade (Claude API)**

Say a routine trims earlier turns of a conversation by replacing their content. With C# SDK v12 it could set `Content` on the `MessageParam` class. Under v13 that type is a union, and although `Role` and `Content` can still be read from it, neither can be set. The routine therefore works in two steps: get the class for the message's role, then use `with` on that object. For the first step, call `TryPickUser`, `TryPickAssistant`, or `TryPickSystem` for one role, or use `Switch` or `Match`.